# Channel name rules in Claude Tag

Claude Tag puts Claude in Slack channels. An organization with many channels can steer where Claude works by channel name, with **Channel name rules**, instead of configuring channels one at a time. The rules have two parts: a **Blocked channel patterns** list and an **Auto-join channels** table. Both are in the **Channels** group on the **Advanced** tab, under **Claude's access > Channels**, on the **Slack** page and on each workspace's page.

A blocked pattern keeps Claude out. Claude won't read or respond in a channel with a matching name, even after someone invites it, although some Enterprise Grid setups are an exception. Adding or @-mentioning Claude in a blocked channel produces a notice that an admin has blocked it there, and Claude says nothing else. A Slack Connect channel, one shared with another company, gets no notice.

An auto-join pattern brings Claude in. Claude joins a public channel at the moment it is created or renamed with a matching name, provided the **Enable Claude Tag** switch covering it is on. Private channels still need an invite, and so do channels that already exist.

Patterns are lowercase, as Slack channel names are, and accept two wildcards:

| Wildcard | Matches |
| - | - |
| `*` | any run of characters |
| `?` | exactly one character |

So `inc-*` covers every name that starts with `inc-`, and `*-confidential-*` covers any name containing `-confidential-`. The list and the table each take up to 50 patterns, and a pattern can be up to 80 characters long.

When one channel matches both kinds of pattern, the block wins. Patterns on the **Slack** page pass down to every workspace, which can add its own but can't remove the organization's.